"Things to do in Paris" is all that a sales manager has in mind when he learns that a conference will leave him two free days in the city. His dates are fixed and his spending money is limited, so a long, unfiltered list would be of little use to him. The Viator app for Claude is designed for moving from a broad idea like this to options that fit a person's plans and budget. He starts by saying where he is going and what he is interested in. From there, he can narrow the results in four ways: by destination, by dates, by price range and by categories. In his case, that means keeping Paris as the destination, giving his two free days as the dates, stating what he is willing to pay, and choosing the categories of experience that appeal to him.